**Exit status of headless `--sdk-url` sessions**

Headless `--sdk-url` sessions communicate over a remote transport. Version 0.3.142 of the Claude Agent SDK for TypeScript changed what happens when that transport closes permanently: the session exits with a non-zero status and writes a diagnostic to stderr. A permanent close means a 401, 403 or 404, or a permanent WebSocket close. Before that release, such a session silently exited 0.